A `null` in `role_ids`, the list of attached RBAC Role IDs in the Anthropic Terraform provider's `anthropic_rbac_groups` data source, has a specific meaning: role data was temporarily unavailable. It does not establish that the RBAC (role-based access control) Group has no roles. The documented response is to retry, which distinguishes the temporary gap from an empty list.